"is too low to start another review" is a phrase that Claude can include in the "⚠️ Code review skipped" comment when Claude Code's Code Review feature skips a pull request. It means that what's left of the budget or balance is less than the expected cost of one review. Ask an Owner to raise the limit or add usage credits.